**Walkthrough: following deal work through the Private Equity plugin for Claude**

The Private Equity plugin in the Claude marketplace has skills for successive stages of a private equity deal. This walkthrough pairs those stages with the example prompts published on the plugin's listing.

**1. Find targets.** The Deal Sourcing example names a sector and a revenue range: "Source acquisition targets in the healthcare IT space with $20-50M revenue". The deal-sourcing skill discovers target companies, checks the firm's CRM (its relationship-management system) for existing relationships, and drafts personalized outreach emails to founders.

**2. Filter what arrives.** Inbound deal flow comes as teasers, broker materials and CIMs (confidential information memoranda). The deal-screening skill tests these quickly against the fund's investment criteria. It pulls out the key deal metrics, applies a pass/fail framework and produces a one-page screening result.

**3. Organize diligence.** The Due Diligence example reads: "Generate a due diligence checklist for a mid-market manufacturing acquisition". The dd-checklist skill builds and tracks comprehensive checklists fitted to the target's sector, the deal type and its complexity. All major workstreams are covered, with request lists and status tracking.

**4. Seek approval.** For the investment committee (IC), the IC Memo example is: "Draft an investment committee memo for our Series C investment in Acme Corp". The ic-memo skill writes a structured memo for deal approval, combining due diligence findings, financial analysis and deal terms in a professional IC-ready document.

**5. Watch the holdings.** The fourth example, Portfolio Monitoring, concerns a fund's existing companies: "Build a quarterly portfolio monitoring dashboard for our Fund III companies".